**Guarding against a stray left arrow in Claude Code**

Clearing the prompt or stepping through prompt history and then hitting the left arrow used to switch to agent view (research preview) at once. Claude Code v2.1.218 introduced a two-second window after those actions in which `←` needed a repeat, pressed one second or more after the first. That release also ignored `←` arriving in pasted or scripted input as a trigger. The on-screen prompts were `Press ← again to go back to agents` when attached to a background session and `Press ← again to open agents` otherwise.